`gcloud auth application-default print-access-token` supplies the credential in the curl example for creating a Claude Message Batch on Google Cloud (Anthropic managed). Its output, a Google application-default access token, is placed in the `Authorization` header as a bearer token, and the request also sets the API version header:

```bash
-H 'anthropic-version: 2026-10-21' \
-H "Authorization: Bearer $(gcloud auth application-default print-access-token)"
```

Both headers accompany the POST to the batches URL on `claude.googleapis.com`.